**Building a competitor comparison before a plugin is available**

Someone whose admin controls plugins does not have to wait before comparing their product with a rival's in Claude Cowork. An ordinary prompt does the whole task:

```
Here's the competitor's site, pricing page, and recent announcements, plus our positioning doc. Build a structured comparison: where we win, where they win, and where it's a draw. Output a PowerPoint deck for sales and an Excel workbook with the feature-by-feature matrix.
```

The step being skipped is adding the Marketing plugin, whose `/competitive-brief` skill is a starting point rather than a requirement.